An operations engineer, Wei, maintains a log of cancelled organization invitations. The response she parses contains the same identifier twice under two names, and her current code stores both in case they ever differ.

They will not differ. In the response of the Claude API's Delete Invite endpoint (`DELETE /v1/organizations/invites/{invite_id}`, which deletes a pending invite), `id` always has the same value as `invite_id`:

```json
{
  "id": "invite_015gWxCN9Hfg2QhZwTK7Mdeu",
  "invite_id": "invite_015gWxCN9Hfg2QhZwTK7Mdeu",
  "type": "invite_deleted"
}
```

The `id` field is deprecated, and `invite_id` is the one that code should read. Wei can drop the second column from her log and point her parser at `invite_id`. Because the two values match, entries that she recorded from `id` already hold the right Invite ID.